"Gaps get found and then forgotten." That sentence states the problem behind one skill in Anthropic's claude-for-legal regulatory-legal plugin. Once policy-diff identifies a shortfall between a regulation and a policy, something has to keep it visible until it is closed and tell the person responsible for closing it. The plugin assigns that job, including ingesting the gaps, tracking remediation status, surfacing aging items, routing to owners and sending Slack notices under per-send confirmation, to the skill called gap-surfacer.